`workspace_id = "proj_01AbCdEf23GhIj"` is taken as written by the Anthropic Terraform provider on Claude Managed Agents on Amazon Bedrock (`platform = "bedrock"`): the provider makes no check that this Amazon Bedrock project exists. When it doesn't exist, the trouble appears in a run that reads or deletes a resource. That run stops with `Cannot tell whether the resource exists`, and Terraform's state still lists the resource afterward. An account without Claude Managed Agents in `aws_region` gets the same message.